Each time Noor starts a parallel Claude Code session for her online shop, the app won't boot until she copies `.env` into the new folder by hand. She has a sticky note reminding her to do it.

The file is missing because a worktree, the separate working directory Claude Code creates for the session, is a fresh checkout. Untracked files such as `.env` or `.env.local` from the main repository aren't part of it. A `.worktreeinclude` file in the project root fixes this: Claude Code copies the files it names automatically when it creates a worktree.

```text
.env
.env.local
```

The file is written in `.gitignore` syntax. A file gets copied only when two things are true: it matches a pattern, and it is also gitignored. Tracked files are therefore never duplicated, and Noor's `.env` qualifies because her `.gitignore` already lists it.